Each month a regional sales manager receives three workbooks, one per territory, and has to produce combined totals and a refreshed presentation. He wants to handle the whole job in one running exchange with an assistant instead of starting over in every file.

Claude for Excel and Claude for PowerPoint, Anthropic's add-ins for the two Microsoft applications, support this. According to Anthropic, Claude can pass context across multiple Excel and PowerPoint files in one continuous conversation. The actions Anthropic lists are reading cell values, writing formulas, merging data sets, editing slides, and carrying the user's conversation across open files.

So the manager opens the three workbooks and the deck. He asks Claude to read the territory figures, merge the data sets, and write formulas for the totals, then continues the same conversation by asking for the slides to be edited.